**Calling a subagent as a tool: the support-desk example in single-agent-loop-kit**

The GitHub repository anthropics/single-agent-loop-kit includes a support-desk example in which a router passes work to subagents, each of which has its own prompt. In the example run named "as-tool", dated 2026-10-09, variant v1 made exactly one change. The `diagnostics` subagent became a tool named `diagnose_device` that returns a structured, checked result. Calling a subagent as a tool is step 4 of the single-agent-loop skill.

The change had two sides in code. On the calling side, `app/orchestrator.py` gained the router tool `diagnose_device`, which has two required parameters, `serial` and `question`. A call that arrives without a serial number is refused in code. `diagnostics` was also removed from the `delegate` enum, the list of values that the router can delegate to.

On the executing side, `app/subagents.py` holds the function `run_subagent_as_tool`. It runs the subagent in a fresh context. The subagent receives its own prompt plus a second prompt file, `prompts/subagent_response.md`. When the subagent finishes, the function checks the result against a schema, `app/subagent_response.schema.json`.

The check treats two kinds of bad output differently. A result that does not fit the schema is still passed on, but it is marked low confidence and carries a caveat. An empty result is an error. The router can therefore receive a conforming result, a nonconforming result with a low-confidence mark, or an error, and a request with no serial number is refused in code.